Editors using a screenplay analysis tool like its "second opinion" box, which prints the guidance that the agent gets from another model. The team plans to move the agent to a newer model and asks whether the box will survive.

On Claude Managed Agents (beta), that other model is an advisor, which the session's primary thread consults mid-turn, and the answer depends on the agent's own model. Agents on these models can pair only with redacted advisors:

- Claude Opus 5 and later
- Claude Sonnet 5.5 and later
- Claude Fable 5.2 and Claude Fable 5.1
- Claude Mythos 5.2 and Claude Mythos 5.1

With a redacted advisor, the agent reads the advice server-side and the client receives `[{"type": "redacted"}]`, so client-readable advice is not available. The team either drops the box or keeps the agent on `claude-opus-4-8` or below, where a plaintext advisor such as `claude-opus-4-8` is valid.